A Claude Code mod is a small TypeScript function that hooks into something Claude Code does. Anthropic gives three examples of such actions: calling a tool, asking for permission, and drawing part of the screen. The mod can run before the action, after the action, or instead of it, which is how mods let a user change Claude Code's behavior.